# Questions from Agent SDK and CLI developers about `disableSideloadFlags` in Claude Code

**Why did my organization set it?**
The common plugin lockdown allows only the official marketplace and the organization's own. Administrators pair that allowlist with the managed setting `disableSideloadFlags` so that plugins can't arrive from a local directory or URL either.

**What gets rejected at startup?**
The `--plugin-dir`, `--plugin-url`, and `--agents` flags, the Agent SDK `plugins` option, and any folders named in the `CLAUDE_CODE_PLUGIN_DIRS` variable.

**Can my Agent SDK application add a plugin folder once the session is running?**
No. Folders added mid-session with the `addPlugins` option are refused.

**Does `--mcp-config` still work?**
It's rejected unless every MCP server in it is an in-process `type: "sdk"` entry. There is also an administrator exception: a `--mcp-config` server whose name appears in the `allowedMcpConfigFlagServers` setting is accepted. A session that uses such a server runs without `--plugin-dir` plugins.

**Which ways of adding MCP servers does it leave alone?**
Three: `.mcp.json`, the `claude mcp add` command, and servers that a local Agent SDK application adds with the `setMcpServers()` method.

**How should an administrator account for that gap?**
Pair `disableSideloadFlags` with the `allowedMcpServers` setting.